**Where can I see how much I've spent on Claude after going over my plan limit?**

Open Settings > Usage in your Claude account (claude.ai/settings/usage). On the paid plans Pro, Max and Ultra, that page tracks usage credits, the pay-as-you-go balance that covers work beyond your plan's included limits. You get three views there: real-time consumption on the usage dashboard, your month-to-date usage credit costs, and a usage history for reviewing past consumption patterns. The dashboard also keeps your included plan usage limits clearly apart from any usage credit consumption, so you can tell which activity your subscription covered and which was billed as credits.